A Claude subscriber holding a Fable limit reset from the Claude Fable 5.2 launch can get spent Fable usage back immediately, whether or not a limit has been hit, as long as the reset hasn't expired. Timing deserves a moment's thought, since a used reset can't be reversed and it only returns usage already spent. To go ahead, the subscriber looks under Limit resets and selects "Reset for free."